Measuring and improving the way a brand shows up across AI answer engines is the purpose of AthenaHQ. The platform describes this work with two terms: Generative Engine Optimization, abbreviated GEO, and Answer Engine Optimization, abbreviated AEO. Its plugin, listed in the Claude marketplace, brings the platform's analysis and workspace management into Claude for authorized users.